`media_type` and `data` appear together in the inline plain text and base64 PDF `source` forms of a Claude API `document` block used for citations. `media_type` states the format and `data` holds the content. Plain text takes `text/plain` with the text itself. A PDF takes `application/pdf` with a base64-encoded string, held in `pdf_base64` in this Python example.

```python
text_source = {
    "type": "text",
    "media_type": "text/plain",
    "data": "Refunds are issued within ten days.",
}
pdf_source = {
    "type": "base64",
    "media_type": "application/pdf",
    "data": pdf_base64,
}
```